Which Anthropic role could change a slab manifest file in an Enterprise Frontier Safeguards (EFS) customer-held Amazon S3 bucket? Among ingest, read, maintenance, media-erasure and verify, only maintenance can: it may write and soft-delete such files as well as read and list them. A second role, read, is limited to fetching and listing objects and their versions in the same place, and the remaining three are shut out. The CloudFormation template applies these grants to `slab-manifest/` and `safeguards-data/slab-manifest/`.